**Architecture decision record: how our scripts select an Anthropic profile**

*Context.* Our automation uses both the Anthropic SDK and the `ant` CLI with Workload Identity Federation (WIF). A profile is a named configuration file that both read. We considered three ways to select one.

*Option 1: rely on the active profile.* It comes from `<config_dir>/active_config`, or is the profile named `default`, and it ranks fifth and last in the SDK's credential order. In `ant` it also loses to the settings for Claude Models on Google Cloud (Anthropic managed), which rank after the federation environment variables and ahead of the active profile. One project, workspace ID or location value, given by a `--google-cloud-*` flag or an `ANTHROPIC_GOOGLE_CLOUD_*` variable, is enough for `ant` to use them and draw its credential from Google Application Default Credentials.

*Option 2: pass `--profile` to `ant`.* This CLI flag stands outside the SDK's order. With the latest version of `ant`, API requests that use it ignore `ANTHROPIC_API_KEY`, `ANTHROPIC_AUTH_TOKEN` and `ANTHROPIC_BASE_URL`.

*Option 3: set `ANTHROPIC_PROFILE`.* The variable loads `<config_dir>/configs/<name>.json` in third place. A name that matches no profile produces an SDK error, with no attempt at the next source.

*Decision.* Option 3, with `workspace_id` written into each federation profile.

```bash
export ANTHROPIC_PROFILE=staging-profile
```

*Consequences.*

- Workspace selection works in `ant`, which does not pass `ANTHROPIC_WORKSPACE_ID` into the exchange when no profile is in use.
- A stray `ANTHROPIC_WORKSPACE_ID` cannot redirect a job, because environment variables never override a field that the profile sets. They fill only omitted fields.
- A constructor argument, `ANTHROPIC_API_KEY` or `ANTHROPIC_AUTH_TOKEN` still outranks the named profile, so scripts must supply none of them.